**Per-user filtering: does it work the same on both session lists in the Claude Compliance API?**

It works on one of them only. The remote session list (`/v1/compliance/apps/sessions/remote`, sessions in the cloud) can be filtered to specific users, and for that you need user IDs from the List organization users endpoint. The local session list (`/v1/compliance/apps/sessions/local`, sessions on users' machines) has no user filter at all.

Listing sessions across the whole organization has no prerequisite, so an organization-wide export can skip the user lookup. In every case the call needs a Compliance Access Key with the `read:compliance_user_data` scope, and the organization has to be a Claude Enterprise organization.